Users of a documentation chatbot type addresses casually, such as `example.com/docs`, and the developer has begun writing code to add `https://` to each one so that it counts as a link. Separately, the bot sometimes cannot follow a link labeled "Contact support" on a page it has just read.

Both cases come down to one rule in Claude Managed Agents (beta): the `web_fetch` tool opens only URLs that have already appeared in the session through an accepted source, such as user message text or an earlier fetched page. A URL can count even when written without `https://`, so `example.com/docs` in relayed user text can qualify as it stands.

The labeled link is harder. `web_fetch` cannot always open a link that shows words in place of its URL, because a fetched page counts where the full URL is shown. If the bot must reach the support page, send that URL in a user message.